**Preparing a change for approval**

A system or process change that needs approval can be put forward as a change management request. So can a change record headed for CAB review, where CAB means change advisory board. A skill in the Claude plugin marketplace produces such a request with two elements included, a rollback plan and an impact analysis. It belongs to the Operations plugin and is called `change-request`.